**The Scheduled tasks notification switch**

The **Scheduled tasks** switch sits under **Notifications** in **Settings** in Claude Desktop on third-party (3P) 20.10192.0 or later. It lets a user turn off the desktop notifications about scheduled runs alone, meaning those sent when a run finishes, fails, waits for the user, or can't start. In the same versions, the notification about a finished run can show a line in which Claude says what it found.